A data analyst attending an agent workshop looks at the projector and cannot find her name among the scores. In Agent Battle, the Claude Managed Agents Minecraft workshop in Anthropic's anthropics/cwc-workshops repository, the fix is on her side. She types `/cwc-fix` in Claude Code, which is also what anyone stuck during setup does. The usual causes of a missing leaderboard row are a dead bot or a wrong `PARTICIPANT` name, the name each player exports before starting.

A related case is a bot that the host's `/admin` panel shows as disconnected. That bot reconnects automatically, so a short drop needs no action. If it stays down for more than 1 minute, the participant who owns it runs:

```bash
./setup.sh --restart
```